`/quick-fix` is one of the example slash commands in `simple-commands.md`, a file in the command-development skill of Anthropic's plugin-dev plugin (claude-plugins-official repository). It is saved at `.claude/commands/quick-fix.md`. Its YAML frontmatter, the settings block at the top of the Markdown file, holds a description, an argument hint and a model choice, and the body opens with the `$ARGUMENTS` placeholder:

```markdown
---
description: Quick fix for common issues
argument-hint: [issue-description]
model: haiku
---

Quickly fix: $ARGUMENTS
```

A sample invocation describes the problem in plain words:

```
> /quick-fix button not responding to clicks
```